**I already have `-e ANTHROPIC_WORK_SECRET` in my `docker run` line. Why isn't that enough?**

That flag forwards a variable your script doesn't have yet. For self-hosted Claude Managed Agents, `ant beta:worker poll --on-work` calls the spawn script once per claimed work item but leaves `ANTHROPIC_WORK_SECRET` unset. The per-session secret arrives in the work-item JSON on stdin, so extract and export it before launching the container:

```bash
#!/bin/bash
ANTHROPIC_WORK_SECRET="$(jq -r '.secret // empty')"
export ANTHROPIC_WORK_SECRET
exec docker run --rm \
  -e ANTHROPIC_SESSION_ID -e ANTHROPIC_WORK_ID -e ANTHROPIC_ENVIRONMENT_ID \
  -e ANTHROPIC_BASE_URL -e ANTHROPIC_WORK_SECRET \
  my-sdk-worker-image
```

The SDK worker inside the image uses that secret, including for memory stores. Give it only to the sandbox serving that session, never log it, and don't forward `ANTHROPIC_ENVIRONMENT_KEY`.